A music school's lesson-scheduling agent has a deploy script that restarts the container after any edit and prints "done" when the command returns. Twice it printed "done" over a dead server, and once it missed a new secret.

The self-hosted Claude Managed Agents Compose stack needs a different command for each file. After editing the settings file, `compose.config.yaml`, run this from the directory that holds it:

```bash
docker compose restart cma-server
```

After editing `.env`, run this, because a restart doesn't reread `.env`:

```bash
docker compose up -d
```

The false "done" has its own cause: the restart succeeds even when the server can't start. The script should finish by checking that this command shows `healthy`:

```bash
docker compose ps cma-server
```